Perseus Vault, the persistent-memory plugin for Claude, provides 122 canonical MCP (Model Context Protocol) tools. They are grouped around entity storage, hybrid search, knowledge-graph traversal, a journal audit trail and state management. The hybrid search combines FTS5 full-text search with dense vector search. Among the operations the tools cover are remember, recall, search and link entities, along with a bi-temporal journal that has an audit trail.